More than 40% of a team's time going to maintenance instead of new feature development is a sign worth checking when deciding whether to modernize legacy systems. Teams above that line face a clear indicator that their productivity could improve dramatically through modernization. The threshold is a general rule of thumb, and it comes from the discussion of organizational readiness in Chapter 07 of The Code Modernization Playbook, the guide published by Anthropic.